The `Authorization: Bearer` header in a cURL request for structured outputs (schema-following responses from Claude) can carry the access token from an `ant` CLI sign-in. It is sent with `content-type: application/json` and `anthropic-version: 2026-10-21`:

```bash
curl https://api.anthropic.com/v1/messages \
  -H "content-type: application/json" \
  -H "Authorization: Bearer $(ant auth print-credentials --access-token)" \
  -H "anthropic-version: 2026-10-21" \
  -d '{
    "model": "claude-opus-5-6",
    "max_tokens": 1024,
    "messages": [{"role": "user", "content": "Extract the name: John Smith wants a demo."}],
    "output_config": {"format": {"type": "json_schema", "schema": {"type": "object", "properties": {"name": {"type": "string"}}, "required": ["name"], "additionalProperties": false}}}
  }'
```

A workload such as a CI job instead uses a token from Workload Identity Federation. Anyone holding a Developer API key can send the key in place of the token.